As a benchmark, WideSearch sets broad web-research tasks whose answer is a table with many rows. Grading looks at two qualities of that table: how complete it is and how accurate it is. Wong et al. introduced it in 2025 in "WideSearch: Benchmarking Agentic Broad Info-Seeking" (arXiv:2508.07999), and Anthropic uses it among the benchmarks in its Claude Platform cost-and-intelligence guide.